**I thought the Wiz connector for Claude only hunted for sensitive data. Does it show who is using which models?**

Finding sensitive data is only one part of it. By integrating via the Claude Compliance API, Wiz maps identity relationships and tracks model usage across the enterprise. The same connector discovers AI projects, models, and users, and it identifies security risks such as elevated roles or sensitive data within knowledge bases.

The Compliance API, which security platforms use to monitor Claude activity, is available to Claude Enterprise plans and Claude Platform customers. In a Claude Enterprise organization, the Primary Owner must enable it before you create an access key and connect Wiz.